The Google Drive integration in Claude lets Claude search a user's Drive and pull content from the files it finds. For a sales proposal deck, enabling it is part of the required context. With the integration on, Claude can draw on discovery notes, RFPs (requests for proposal), competitive analysis and past proposals, so the slides reflect actual client materials.